# Five mistaken beliefs about turning off Claude's thinking

The `thinking` parameter of the Claude API controls whether Claude reasons before responding, and `output_config.effort` sets the effort level. Each belief below leads to a 400 `invalid_request_error` or a wrong fix for one.

**"Every model has an off switch."** Claude Mythos Preview does not. That model always thinks and rejects `"disabled"`. To get less thinking from it, leave `thinking` out of the request and lower the effort.

**"`between_tools` is a kind of thinking, so top effort is allowed."** Claude Sonnet 5.5 uses `{"type": "between_tools"}` as its off setting, and the effort errors treat it that way. Combining it with `xhigh` or `max` fails, and the error text speaks of thinking being "disabled".

**"Leftover thinking fields are ignored once thinking is off."** They are rejected. When the type is `"disabled"` or `"between_tools"`, the object may not include `display`, `budget_tokens` or `block_binding`.

**"Effort can move up or down on any turn."** With thinking off, a model that enforces the rule refuses a per-message effort change (one that sets a new level partway through a conversation) when the new level differs from the one in effect. The error advises keeping the existing level or enabling thinking.

**"After that error, per-message effort has to be abandoned."** Removing the change is only one fix. An application that sees "effort cannot change when thinking is disabled on this model" and depends on those changes should use adaptive thinking instead. Either omit `thinking` or send:

```json
{"thinking": {"type": "adaptive"}}
```